**Q: I've spent years watching people find "signals" by testing enough ideas until one looks good. With agents churning out hypotheses, what controls does the scoring step have?**

Anthropic's guide "The AI Investment Firm" describes two in its agent-run quant research loop. The evaluator agent, whose job is to score each signal against the firm's criteria, uses multiple-testing controls, which account for many ideas being tested. It also uses a holdout set, meaning data kept aside, that the agents can't access. The signals being scored start as hypotheses from a planner agent and are coded and tested by researcher agents. Human researchers then review the scored signals and decide which to pursue.